A product owner learns that her engineering team is adopting an AI coding agent and asks a direct question at the planning meeting: which decisions stay with people, and which work gets handed over?

The IDC Business Value Solution Brief for Claude Code, sponsored by Anthropic, shows how four U.S. organizations divided it. They gave Claude Code more of the routine work of the software development life cycle (SDLC). Product direction, prioritization, compliance decisions, and other critical work remained with their employees. IDC's study likewise named product direction, prioritization, and compliance among the areas where human judgment still matters most. Her team could use that split as a starting point for its own discussion, keeping in mind that it describes what four organizations were doing when IDC interviewed their engineering leaders in Q1 and early Q2 of 2026.